Between festival seasons, a ticketing startup shuts down the extra deployments that connect Claude to its seating server. A developer writing a recurring certificate check plans to cover only whatever is running that day.

That list would be incomplete. For an MCP tunnel in Claude Enterprise, the audit of certificate authorities (CAs), which Anthropic uses to verify the startup's proxy, covers every install of the tunnel. It runs after setup and then on a schedule:

1. Print the CA fingerprint of each install, counting stopped installs and any that share a cluster or host.
2. Compare those fingerprints with **Certificates** on the tunnel's page in **Organization settings > Tunnels**.

A listed CA that nobody can account for goes to an Owner for the "Revoke an unused certificate" procedure, and is handled as a compromise if it remains unexplained.